Two cousins who live in different US states compare notes over the phone. One has heard that app stores now verify ages and pass them along to apps such as Claude. The other has seen nothing of the kind on her phone and suspects he has it wrong.

Both experiences are possible. The requirement that app stores verify users' ages and share that information with app developers comes from new laws in certain US states, and it is being rolled out in stages across different states. Claude uses that information, where app stores share it, to enforce its minimum age in the Claude mobile app. The staged rollout concerns the app-store verification. The age rule itself is broader: Anthropic requires all users to be at least 18 years old to create and use a Claude account.